`web_search_20250305`, the basic version of Claude's web search tool, is the only version offered on Claude Models on Google Cloud (Google managed) and Microsoft Foundry (hosted on Azure). Access there is through the Messages API and excludes dynamic filtering, in which Claude runs code to filter results before they reach the context window. Microsoft Foundry (hosted on Anthropic) lists web search in the Messages API on all models without this limitation.